Players of a complex board game settle disputes with a referee bot that carries a long rulebook in its prompt. After changing follow-up calls to upload only the newest question, the developer plans a benchmark: the old build with prompt caching against the new build without it, on the theory that one replaces the other.

The two Claude API features remove different work. Prompt caching spares the model from reprocessing the prefix. A message thread spares the client from uploading the conversation again on calls after the first. With a thread, the model still reads the whole conversation, and the thread itself caches nothing.

Caching therefore stays in the referee bot, and the thread is measured on top of it. A valid benchmark compares threaded with unthreaded requests while caching is on in both versions.